**Worked example: a Team plan member sees a shared limit message**

Priya uses Claude through her company's Team plan. On Thursday afternoon Claude shows her "You've reached your team's shared weekly usage limit." She has barely used Claude this week, so she suspects a mistake.

*Step 1: identify whose limit it is.* The message is about a cap on the total usage of the whole team. That cap is separate from Priya's own limits, which explains why she can see the message with usage left. A daily counterpart also exists: "You've reached your team's shared daily usage limit."

*Step 2: find out whether usage credits are on.* Usage credits let requests continue past a limit at pay-as-you-go pricing. If they are turned on, Priya carries on using them. If they are off, she has to wait until the shared limit resets.

*Step 3: apply the same check to her own limits.* The next week Priya works heavily and nears her own weekly limit. Her paid plan has usage credits enabled in Usage settings, so reaching a weekly limit or a five-hour session limit does not halt her. Her requests run on credits until the monthly spend limit is reached, or until the credit balance runs out with auto-reload off.

*Step 4: read a leftover warning correctly.* At the moment of the switch, the warning about approaching her limit is still on screen, and it looks as though she has been cut off. She sends another request. It goes through, and the message changes to "Now using credits."